**How to manage roles and participants with ZoomMtg**

These steps apply to the Zoom Meeting SDK Web Client View, the full-page Zoom interface controlled through the global `ZoomMtg` object, as documented in the Zoom plugin's Client View skill.

1. **Obtain the host role.** A user who has the host key passes it to `claimHostWithHostKey`. The role is taken back with `reclaimHost`, which receives an empty object.

```javascript
ZoomMtg.claimHostWithHostKey({ hostKey: '123456' });
ZoomMtg.reclaimHost({});
```

2. **Let people in.** `admitAll` admits everyone from the waiting room in one call.

```javascript
ZoomMtg.admitAll({});
```

3. **Assign roles.** `makeHost` makes a participant the host, `makeCoHost` appoints a co-host, and `withdrawCoHost` removes a co-host. Each identifies the person by `userId`.

```javascript
ZoomMtg.makeCoHost({ userId });
ZoomMtg.withdrawCoHost({ userId });
ZoomMtg.makeHost({ userId });
```

4. **Hold or remove a participant.** `putOnHold` takes the flag `bHold: true` alongside the `userId`, while `expel` removes the participant.

```javascript
ZoomMtg.putOnHold({ userId, bHold: true });
ZoomMtg.expel({ userId });
```

5. **Lock the meeting** with `lockMeeting` and the flag `lock: true`.

```javascript
ZoomMtg.lockMeeting({ lock: true });
```

6. **Finish.** Two methods close out a session, and they differ in effect and in who may call them. `leaveMeeting` leaves the meeting. `endMeeting` ends it and is host only.

```javascript
ZoomMtg.leaveMeeting({});
ZoomMtg.endMeeting({});
```